**`case.yaml` in Claude Code plugin evals**

`case.yaml` is the file you place beside a case's `prompt.md` when a test case for `claude plugin eval` (Claude Code v2.1.269 or later) needs setup beyond its prompt. Its `context` block can supply fixture files, a git repository, an earlier conversation to continue, or fixture directories Claude may read. Without that setup, the run begins in an empty workspace. The file must also contain `schema_version: "1.1"` and a `name`.

```yaml
schema_version: "1.1"
name: changelog-from-diff
context:
  add_dirs: [resources]
```